To direct a staged HubSpot post to the right social account, Claude needs the account's ID, because a platform name is not what the field takes. The way to get it is to list connected accounts with `GET /marketing/v3/social/channels`, find the one whose `type` matches (`INSTAGRAM`, `FACEBOOK`, `TWITTER`, `LINKEDIN`), and read its `id`. That value goes into `channelId`, as set out by the canva-creator skill's HubSpot staging reference in Anthropic's small-business plugin.